`downloads.claude.ai` appears on a Claude Desktop on third-party (3P) firewall allowlist for several reasons, including update binaries, the VM workspace bundle, and the Claude CLI binary. SSH remote sessions, an optional feature, are another reason to allow it. An administrator who enables these sessions needs the host open on the perimeter firewall, and the sessions count as enabled when `sshHostAllowlist` is set.